**`UserPromptSubmit` and `UserPromptExpansion`**

`UserPromptSubmit` is the Claude Code hook event that fires when a prompt is submitted, before Claude processes it. Despite the name, it also fires on turns that Claude Code starts on its own. `UserPromptExpansion` covers a different moment: a command typed by the user expands into a prompt, and the event fires before that prompt reaches Claude. A hook on `UserPromptExpansion` can block the expansion.